# Troubleshooting: a Claude Code skill is not being used

A skill is a set of task instructions in a `SKILL.md` file, with a name and description in its frontmatter, that Claude Code activates when a request fits.

**How do I tell whether a skill was used?**
Look at the terminal. Claude Code displays the skill loading there when it matches one to your request.

**The skill exists, but my request did not activate it.**
Reread the description. Claude decides by comparing your request against every available skill description and activating the ones that match. Check that the description actually covers the task you asked for. This one names both what the skill does and when it applies:

```yaml
description: Reviews pull requests for code quality. Use when reviewing PRs or checking code changes.
```

**The skill works for me, but a teammate who cloned the repository does not have it.**
Check where it is stored. A skill in `~/.claude/skills` is personal and lives in your home directory. To share it, place it in `.claude/skills` in the repository's root directory and commit it with the code, so that anyone cloning the repo gets it automatically.

**The skill works in one project but not in my others.**
It is probably a project skill, stored in that one repository. Move it to `~/.claude/skills` if it reflects your own preferences, such as commit style, documentation format, or the way you want code explained. Personal skills follow you across all projects.

**I cannot find the personal skills directory on Windows.**
The Windows path is `C:/Users/<your-user>/.claude/skills`.